**When the deliverable is a file, not chat text**

A reporting tool may need Claude to hand back a spreadsheet, a slide deck, a text document or a PDF. The Claude Messages API covers this with Agent Skills, which are sets of task-specific instructions and files that Claude brings in when they are relevant. Anthropic supplies pre-built skills under IDs that include `xlsx` for spreadsheets, `pptx` for presentations, `docx` for documents and `pdf` for PDFs. They are switched on through `container`, next to the code execution tool.